One model has `inference_geo` support (the data residency control over where inference runs) in both the Messages API and Managed Agents on the first-party Claude API, yet is absent from the data residency lists of Claude Platform on AWS and Claude Models on Google Cloud (Anthropic managed). That model is Claude Mythos Preview. Anyone pairing it with a chosen inference geography should plan on the Claude API.